The Claude Code GitHub Action (`claude-code-action`) is a workflow integration configured through workflow files, and it should not be confused with related products. Code Review provides automatic review on every pull request and needs no workflow to be written. Claude Code in the cloud runs Claude Code sessions on cloud infrastructure instead of your own machine. The GitHub Enterprise Server integration is for using Claude Code with self-hosted GitHub.